How many connections does a stock-photo captioning service need when an agent spreads 900 images over parallel workers, each calling the service's keyword tool? The developer was about to open one listener per worker and build a router for the replies.

One stream is enough. In Claude Managed Agents (beta), the workers are threads of a dynamic workflow run, and their calls to the client appear on the primary thread's stream, which is the session-level event stream. That covers three kinds of call: custom tools, tool confirmations, and sandbox tools when the sandbox is self-hosted.

Each event has a `session_thread_id` naming the run's thread that made the call, which helps with logging. The reply doesn't need it. The client answers with the `custom_tool_use_id` or the `tool_use_id` alone, so the router can be dropped.